The processing pattern recommended by the Zoom plugin's webhooks runbook (partner-built, in Anthropic's knowledge-work-plugins repository) has three parts. A Zoom webhook handler should respond with HTTP 200 quickly. It should process business logic asynchronously. It should also be idempotent for retries, meaning safe to re-run when the same event is delivered again. The runbook lists this as step 5, "Confirm Processing Pattern".